**Q: I learn better from notebooks than from reading a repo. Does the pull request review crew have one I can step through, ideally with the Agent SDK?**

It does. The pr-review-crew quickstart in anthropics/claude-quickstarts links a notebook titled "Unblocking Code Review with the Claude Agent SDK", kept in the anthropics/claude-cookbooks repository at `claude_agent_sdk/pr_review_crew/pr_review_crew.ipynb`. The notebook finds, proves and fixes on the demo pull request. That demo is a change to a small shop, `tinyshop/`, which adds a button to quote postage and contains a bug that none of the change's own tests catch. The README lists a second notebook too, which builds the same steps natively on Claude Managed Agents.